**Q: What building blocks does the Pitch Agent's pitch-deck skill expect on a slide?**

The `formatting-standards.md` reference of the pitch-deck skill, part of the Pitch Agent plugin in Anthropic's anthropics/financial-services repository, names five common elements: header sections with titles and subtitles, content boxes with label sidebars, tables for structured data, charts for visual data representation, and footnote bars at the bottom of the slide. These are common elements and not a fixed layout. The file notes that slide layouts vary with content requirements and template design, and that the specific layout should follow the template provided.